**I set `model` in our Claude Code managed settings, so everyone is locked to that model. Why are people still switching?**

The managed `model` key sets a default and doesn't lock anything. Developers can change it with the `--model` flag, the `ANTHROPIC_MODEL` environment variable, or the `/model` command.

To actually restrict the choice, deploy `deniedModels`, or deploy `availableModels` together with `enforceAvailableModels`. The second key in that pair is what covers the Default option in the model picker.

The managed `fallbackModel` key works the same way. A developer can replace its value with the `--fallback-model` flag, and you limit it by deploying either `deniedModels` or `availableModels`.